On Google Cloud (Anthropic managed), the beta Retrieve a Memory endpoint is reached through `claude.googleapis.com` and returns one memory from a memory store. The Google Cloud project and the workspace ID are part of the URL, under the `global` location. The bearer token is an access token printed by gcloud:

```bash
curl https://claude.googleapis.com/v1/projects/$ANTHROPIC_GOOGLE_CLOUD_PROJECT/locations/global/workspaces/$ANTHROPIC_GOOGLE_CLOUD_WORKSPACE_ID/invoke/v1/memory_stores/$MEMORY_STORE_ID/memories/$MEMORY_ID \
    -H 'anthropic-version: 2026-10-21' \
    -H 'anthropic-beta: agent-memory-2026-07-22' \
    -H "Authorization: Bearer $(gcloud auth application-default print-access-token)"
```